Picture model calls from a self-hosted Claude Managed Agents server that include `User-Agent` and `metadata.user_id`, lack all three `anthropic-managed-agents-*` headers for session, agent, and environment IDs, and travel over no direct connection to Anthropic, although Anthropic runs the model and handles the calls. That combination is what you get by configuring Microsoft Foundry as the inference provider, the service that answers the server's model calls.